A front-end developer at a property-management firm wants her maintenance calendar to sit beside the Claude chat. Drafting a constants file, she guesses at names for each place it could appear and writes down `sidebar`.

For an MCP App, the names come from the MCP Apps SDK, which defines three display mode values: `inline`, `fullscreen`, and `pip`. `sidebar` is not one of them, and listing or requesting it produces an invalid params error.

The value she needs is `fullscreen`. On the web and in Claude Desktop, Claude reports `inline` for a view (one rendered instance of the app's UI) in the conversation, and `fullscreen` for a view in the side panel or full screen. Before showing a mode button, she checks `hostContext.availableDisplayModes`, where Claude lists `inline` and `fullscreen`, or only `inline` where views can't leave the conversation.